**Avoiding quality regressions while cutting Claude API spend**

A change that lowers a Claude API bill, such as reducing effort or dropping to a cheaper model tier, can also make the product worse, and without measurement the savings and the regression cannot be told apart. The safeguard is a robust eval suite, meaning test cases run against each configuration to check its pass rate. This requirement for teams tuning their own workloads comes from the Claude Cookbook guide "Cost Optimization on the Claude API" (August 9, 2026), which does not itself teach how to build evals.